# Case study: a Ruby shelf-photo checker leaves Claude Opus 4.5

Suppose a Ruby application sends photos of store shelves to the Messages API, receives JSON describing gaps, and draws boxes on the originals. It runs on Claude Opus 4.5 and is moving to Claude Fable 5.2. Migration steps for older Opus models are cumulative, so items for "4.6 or earlier" apply alongside those for "4.5 or earlier". Four of them shape this project most.

The photos come first. An application leaving Claude Opus 4.6 or earlier budgets for higher image resolution and token cost on Claude Fable 5.2. The box-drawing routine rescales coordinates, so it has to be updated.

Text counts are suspect too, because identical text can take more tokens on Claude Fable 5.2. The team recounts its prompts and only then revisits `max_tokens` and its compaction triggers. Teams on other SDKs look for `maxTokens` (Java, PHP) or `MaxTokens` (C#, Go).

Next is the JSON. The old code used two techniques: an assistant prefill that opened the reply, and the `output_format` parameter. The prefill becomes a system prompt instruction. The parameter becomes `output_config.format`, written `output_config.format_` in Ruby, `outputConfig.format` in Java and PHP, and `OutputConfig.Format` in C# and Go. In an organization with customer-managed encryption keys, neither format parameter is sent, and the application validates the JSON itself.

The last item is generation control. The old requests carried this setting:

```text
thinking: {type: "enabled", budget_tokens: N}
```

It is removed, and the team chooses an effort level, the parameter that sets how deeply Claude Fable 5.2 thinks. `temperature`, `top_p` and `top_k` are removed from the request as well.